After switching models in Claude Cowork, a graduate student named Henrik opens the small picker under the message box and finds one entry grayed out. He also isn't sure how the short label on the picker relates to the longer names in the menu.

Henrik is looking at Cowork's approval modes, which set when Claude asks before it acts. On accounts where Chat and Cowork are separate options, there are three:

| Menu name | Picker label |
| - | - |
| Manually approve | Manual |
| Automatically approve | Auto |
| Skip all approvals | Skip |

A mode that can't be used with the selected model is grayed out, which explains what he sees. The plan can matter too: on Team and Enterprise plans, an admin decides which modes members get. Skip all approvals can put his data at risk.